Control blocks in Anthropic's Compliance API remote session messages omit tool input, yet two `remote_tool_call` requests can still be compared, because identical arguments produce identical hexadecimal SHA-256 hashes in `input_sha256`. One caution applies: a request that asks the computer to say what became of a call may not contain that call's arguments. Which computer the call targeted, by the name the session reported, is given on both `remote_tool_call` and `remote_tool_result` events in `host`. A refused request that named no computer shows `unknown` there.